**My reviewer subagent comes back with things like "possible race somewhere in the cache layer". How do I get findings the lead can actually check?**

Fix the report format in the reviewer's own `system` prompt. For a concurrency reviewer in a Claude Managed Agents multiagent session (beta), require three parts per finding: file:line, the interleaving that triggers the bug, and a suggested fix. Limit it to the files it was pointed at, and have it state plainly when it found nothing. In Python:

```python
system="Review only the files you are pointed at. Look for concurrency bugs: unsynchronized shared state, lock ordering, non-atomic read-modify-write, retries without idempotency. Report each finding as file:line, the interleaving that triggers it, and a suggested fix; say plainly if you found none."
```

Only the subagent's report comes back to the lead, so the evidence has to be in it.